For a whole semester, Amara has pasted her programming assignments into a chatbot and submitted what came back. Now she is studying for the computer science final and notices that she cannot write a loop without help. She does not want to give up AI, but she wants a different relationship with it.

The change she is after is the stated goal of AI Fluency for Students, a course on Claude Academy. The course aims to transform AI from a tool that does work for you into a partner that helps you do your own work better.

So far, Amara has used AI in the first way. The part of the course that explores AI as a learning partner, which follows its opening material on the 4D Framework, speaks most directly to her situation.